**The Morningstar Plugin for Claude: An Overview**

The Morningstar plugin is listed in the Claude plugin marketplace on claude.com. According to its listing, the plugin enables financial analysis using Morningstar's proprietary data and research, and it does so through the Morningstar MCP server. That server is the connection by which Morningstar's data and research reach the analysis.

Five skills make up the plugin, each a named capability meant for a particular kind of request: `datapoint-finder`, `fund-comparison`, `fund-screener`, `fund-summarizer` and `medalist-rating-analyzer`. Two of them show how different those requests can be.

The `datapoint-finder` skill deals with vocabulary. Morningstar has official names for its datapoints, and this skill finds them using buckets organized by topic. It applies when a user asks to find, browse or name a datapoint. A typical request is "what's the datapoint for expense ratio".

The `medalist-rating-analyzer` skill deals with one fund. It analyzes that fund's Morningstar Medalist Rating, pillar scores included, and works from live Morningstar MCP data. Its intended use is a request to rate, analyze or look up a specific fund, which the user can identify by ticker, by name or by Morningstar ID.

The first skill therefore begins from a concept such as expense ratio and finds Morningstar's official name for it, while the second begins from an identified fund and analyzes its rating.